The Spend Limits API has a usage credits prerequisite that varies with the type of Claude Enterprise plan. Usage-based Enterprise plans require no usage credits setup. Seat-based Enterprise plans must turn on usage credits in claude.ai Organization settings, where the toggle reads either **Turn on usage credits** or **Enable extra usage**. Anyone unable to switch it on can ask the primary owner, an organization owner or the Anthropic account team.